**Error: `fast speed not supported for model`**

`fast speed not supported for model` is the error that a self-hosted Claude Managed Agents server returns when you save an agent with `speed` set to `"fast"` and the server does not accept fast mode for that agent's model. The save fails. Agents that already exist are treated differently: should the server stop accepting fast mode for their model later, for example after a change of inference provider, they run at standard speed and no error is raised.